A complete rate limit report from the Claude Admin API may span more than one response, so code that reads a single response can miss entries. The fix is to page through the results as with members or any other Admin API list. This applies to both rate-limit lists: the organization-level `rate_limits` and the per-workspace `workspaces.rate_limits`. The Python SDK pages the workspace list during iteration:

```python
for item in client.beta.organization.workspaces.rate_limits.list("wrkspc_..."):
    print(item)
```